Protected health information (PHI) must be kept out of Claude Design projects and design systems that have been moved into Claude, because they aren't covered under the organization's business associate agreement (BAA). Anthropic issued this warning in its changelog on December 1, 2026. The same entry explained that moving projects requires an Owner to turn on two things, Artifacts and Design, when the organization has the HIPAA-ready configuration.